Questions about a past scheduled trigger in Claude Managed Agents (beta) each map to a field of one record. Which deployment fired? See `deployment_id`. What triggered it, and for what time? See `trigger_context`, for example `{"type": "schedule", "scheduled_at": "2026-05-09T00:00:00Z"}`. Which agent version was involved? The `agent` field gives type, id and version. The outcome is in `session_id` and `error`, and the record's timestamp is `created_at`. The record has its own `id`, such as `drun_01abc124`, and its `type` is `"deployment_run"`.